**`limit` in List Bundle Credentials**

`limit` is an optional query parameter of List Bundle Credentials, the beta Claude API endpoint that lists the credentials a Claude Tag Bundle holds. It sets how many items one page of results contains. The value is a number in int32 format between 1 and 100, and it defaults to 20 when omitted. This request asks for 50 items per page:

```
GET /v1/organizations/claude_tag/bundles/{bundle_id}/credentials?limit=50
```